`onMeetingStatusChanged(MeetingStatus status, int iResult)` is the callback that triggers chat setup in the complete integration example for the Zoom Windows Meeting SDK, included with the Zoom plugin in Anthropic's knowledge-work-plugins repository. It acts only when `status` equals `MEETING_STATUS_INMEETING`. At that point it calls the example's `onInMeeting` helper, which initializes the chat controller and sends a greeting to all participants.

```cpp
void MeetingServiceEventListener::onMeetingStatusChanged(
    MeetingStatus status,
    int iResult
) {
    if (status == MEETING_STATUS_INMEETING) {
        onInMeeting(g_meetingService);
    }
}
```